**Q: We're a Microsoft Entra ID shop, and the AWS example for Claude apps gateway is all Okta. I assume we have to rewrite the whole config?**

You only touch one block. In the example `gateway.yaml`, Okta-specific settings live in `oidc` and nowhere else, so `listen`, `session`, `store` and `upstreams` need no changes for the identity provider. Moving to Entra ID takes three edits: point `issuer` at your tenant, delete the `userinfo_fallback` key, and drop `groups` from the scopes. The two lines that change in place end up like this:

```yaml
oidc:
  issuer: https://login.microsoftonline.com/<tenant-id>/v2.0
  scopes: [openid, profile, email, offline_access]
```

Keep `client_id`, `client_secret` and `allowed_email_domains`, filled with your own values. The AWS configuration is a working example to adapt, not a supported production deployment.